**The project's principal set as a boundary target**

The principal set of the service account's project is where a Principal Access Boundary policy is bound when Claude Tag acts as a dedicated Google Cloud service account. The policy must also list that project, because Google's list of covered permissions includes permissions on service accounts. This set is broad: it holds all service accounts, workload identity pools, and Google Cloud agent identities in the project. To keep the policy from affecting those others, use a dedicated project or add a binding condition on `principal.type` or `principal.subject`.